The director of a US community theater, Ruth, wants ten staff members to use Claude and prefers to pay once for a whole year. Her board has asked when the money would leave the account and roughly how much it would be.

An annual Claude Team plan fits her preference, and Anthropic's annual billing example matches her case. In that example the annual subscription starts on January 1 with 10 Standard seats. The charge is $20 × 10 seats × 12 months = $2,400, due on January 1, the start date. Ruth can tell the board that in this example the full year is charged on the first day of the subscription. The figure uses US prices and excludes taxes, and prices and plans are subject to change at Anthropic's discretion, so she should confirm current pricing at claude.ai/upgrade before presenting a final number.